**After exporting Claude remote session transcripts, I'd like a check that flags incomplete records. Which fields should it look at?**

The Compliance API, available to Claude Enterprise organizations, uses two separate markers, one per block and one per message.

On a content block, `"truncated": true` means a byte cap cut it short. The caps are the request parameters `tool_use_input_max_bytes` for tool call inputs and `tool_result_max_bytes` for tool results, so part of the block is present and a refetch with a higher cap can return more.

On a message, `content_unavailable: true` means its content cannot be returned at all, for example because it exceeds size bounds.

Your check should inspect both levels, since a message with `content_unavailable: false` can still contain a truncated block.